A city-council tracker stores its meeting records with a character count for each file, and one year's records total about 2 million characters. The developer wants Claude Fable 5.1 to read the year in one request and has no idea how characters relate to the model's limit.

The limit is the context window, which is 1M tokens on Claude Fable 5.1. On the current tokenizer (the component that splits text into tokens, introduced with Claude Opus 4.7), 1M tokens corresponds to roughly 2.5M Unicode characters or about 555k words. Two million characters sit under that estimate, so one year should fit, while two such years together would exceed it.

An older estimate of about 750k words per 1M tokens describes models from before that tokenizer and overstates what Claude Fable 5.1 holds. All of these conversions are approximate.